# Fill in the Blanks: Claude Tag Bundle Calls in the Python SDK

Complete each snippet for the Claude Tag API, which is in beta and restricted to Claude Enterprise organizations. A Bundle is a named set of access that Claude can use where it is attached in Slack. Assume `client = anthropic.Anthropic()` and an Enterprise Admin API key with the scopes `read:claude_tag` and `write:claude_tag`.

**1.** You don't know any Bundle IDs and want to see them all.

```python
bundles = client.beta.organization.claude_tag.bundles.____()
```

**2.** You have the ID and want that Bundle's name.

```python
bundle = client.beta.organization.claude_tag.bundles.____("capp_011CZkZjLP1cWxj5EtMmdgbq")
print(bundle.____)
```

**3.** You want the Bundle available across a workspace.

```python
target = client.beta.organization.claude_tag.bundles.targets.create(
    "capp_011CZkZjLP1cWxj5EtMmdgbq",
    target={"type": "____", "____": "slws_011CZkZnWa7xPc3uJfZe5LgT"},
)
```

## Answers

**1.** The method is `list`. Results arrive newest first, and looping over `bundles` with `for` pulls in later pages automatically. The underlying response keeps the Bundles in `data` next to a `next_page` field.

**2.** The method is `retrieve`, which reads the single Bundle whose ID you send, and the attribute is `display_name`.

**3.** The type is `slack_workspace` and the key is `slack_workspace_id`. The `slws_` value comes from the List Slack Workspaces endpoint. For a channel, the same `targets.create()` method takes the type `slack_channel` and the key `slack_channel_id` with an `slch_` value.

**Discussion.** Would snippet 3 suit a sensitive Bundle? It would not. A workspace attachment carries the Bundle into public channels as well as private ones, and people in a channel can use its Bundles through Claude. Choose a channel target that points to a private channel instead.